An IT administrator at a regional hospital network, Dmitri, wants a script that reads the organization's Zoom configuration and changes it, including the options that are locked.

The Zoom Accounts API has a read-and-update pair for each, as listed in the Accounts reference of the Zoom plugin, a partner-built Claude plugin in anthropics/knowledge-work-plugins:

```
GET   /accounts/{accountId}/settings        accountSettings
PATCH /accounts/{accountId}/settings        accountSettingsUpdate
GET   /accounts/{accountId}/lock_settings   getAccountLockSettings
PATCH /accounts/{accountId}/lock_settings   UpdateLockedSettings
```

Ordinary account settings live at `settings`, and locked settings have their own path, `lock_settings`. On both paths `GET` reads and `PATCH` updates. Dmitri prefixes each path with the base URL `https://api.zoom.us/v2`. Because Zoom scopes are defined per operation, he checks the API Hub page of each of the four operations for the exact scopes before implementing.